To interrupt a local Zoom recording and pick it up again, a Windows app makes two calls on the recording controller, an `IMeetingRecordingController`. The Meeting SDK example in the partner-built Zoom plugin treats both the same way: it stores the returned `SDKError` and reports success only when the value equals `SDKERR_SUCCESS`.

```cpp
SDKError err = g_recordController->ResumeRecording();
if (err == SDKERR_SUCCESS) {
    std::cout << "Recording resumed" << std::endl;
}
```

The call that continues the recording is `ResumeRecording()`, and the one that halts it beforehand is `PauseRecording()`.